To save money, an engineer at a translation agency wants older files in an Amazon S3 bucket moved to a cheaper archive tier. A colleague suggests locking objects against deletion at the same time. The bucket is the one that the agency's Claude workspace writes to.

Either change breaks it as customer-owned storage for Enterprise Frontier Safeguards (EFS, in beta). Turning on S3 Object Lock makes the bucket fail **Test setup** and Anthropic's daily check. Adding a lifecycle rule that expires or archives objects has the same result. The daily check covers each bucket that a workspace uses or that shows as **Draining**.

There is one supported way to change the bucket's lifecycle rules, which is setting `ReviewExpiryDays`. The engineer should drop both proposals for this bucket.